**`transport` and `token` in the MCP tunnels beta (C# SDK)**

`transport` is a read-only object on the `Tunnel` type in the MCP tunnels beta, where MCP stands for Model Context Protocol. `token` is the one-time relay token, and it is returned in the response that creates a tunnel. The Anthropic C# SDK added both in version 12.52.0, dated 2026-09-30, with MCP tunnels in beta.